`claude_code_self_hosted_orchestrator_queue_circuit_broken_sessions` counts sessions blocked from spawning in a Claude Code self-hosted environment, and any value above zero should trigger an alert. A blocked session stays blocked until a user sends it a new message or an Owner retries it from the environment's **Activity** tab. For that reason the count can remain above zero after you fix the underlying cause. The series comes from the orchestrator, the optional process that starts runners as sessions queue. Self-hosted environments are in public beta on Team and Enterprise plans.